**Architecture decision record 014: keep the agent loop in our Go service**

**Status:** accepted.

**Question.** Should our support agent move to Claude Managed Agents (beta)?

**Options.** With Managed Agents, the server manages a stateful agent, Anthropic hosts tool execution, agent configs persist, and each session gets a sandbox. With the Messages API, Anthropic's primary surface, we write a custom agent loop ourselves. That surface also provides single requests, streaming chat, tool use, batch processing, prompt caching, and structured outputs.

**Finding.** We consulted the `claude-api` skill, an Agent Skill that equips Claude with current reference material for both surfaces. Its Managed Agents docs give Go-specific guidance on creating persistent agents, starting sessions, streaming events, and handling tool confirmations. They also list deployment constraints, that is, which platforms support Managed Agents. Ours does not. The alternative on such a platform is the Messages API with tool use.

**Decision.** We stay on the Messages API and own the loop.

**Consequences.**
- *Function calling.* The skill pairs the conceptual foundations of tool use with language-specific examples. It includes the tool runner, which is in beta and available for Go.
- *User interface.* Our chat window displays text incrementally, and the skill's streaming patterns give implementation details for that.
- *Conversation history.* Our loop edits earlier turns, and some history edits invalidate `thinking` blocks. The skill has a subcommand that locates such edits, measures them, and repairs them:

```text
/claude-api preserved-thinking-migration
```

**Revisit when** we deploy to a platform that supports Managed Agents.